**Claude Platform on AWS calls that need no workspace header**

Creating a workspace or listing workspaces on Claude Platform on AWS is an organization-level operation. Fetching, updating, or archiving one does identify a particular workspace, but the `wrkspc_` ID travels in the URL path. For all five operations, a caller can leave out `anthropic-workspace-id`, the header that inference and resource calls carry. These operations are the workspace endpoints of the Admin API.